Every seat on the Claude Team plan for scientists includes everything in Claude Team. That covers three products, Claude Science, Claude Code, and Claude Cowork, along with central billing and administration and single sign-on (SSO). The list is the same for Standard seats and Premium seats. Claude Science needs one extra step: an Owner or Primary Owner has to turn it on in Organization settings > Claude Science.